A consultant has piled up a great many past coding sessions on a laptop with modest memory. He worries about how much memory it takes to reopen an earlier conversation and asks whether that was ever improved.

It was, in Claude Code 2.1.30. The `--resume` flag continues an earlier session, and this release improved its memory usage. Anthropic's changelog reports a 68% reduction for users with many sessions, so the figure is tied to people in the consultant's position and is not given for every user.

The saving came from a change in how sessions are loaded. Version 2.1.30 replaced the session index with lightweight stat-based loading and progressive enrichment. Running 2.1.30 or later and using `--resume` puts him on a release that follows this change.